**Q: If I just drop `service_tier` from my Messages API call, the request stays on standard capacity, right? It's an internal tagging script and doesn't deserve our priority allotment.**

Leaving it out does the opposite of what you want. For an organization with a Priority Tier commitment (Anthropic's legacy prioritized capacity, no longer sold), the default value `"auto"` uses Priority Tier whenever capacity is available. To serve the request from standard capacity alone, set `service_tier` to `"standard_only"` explicitly. With the Python SDK:

```python
client = anthropic.Anthropic()

message = client.messages.create(
    model="claude-haiku-4-5-20251001",
    max_tokens=1024,
    messages=[{"role": "user", "content": "Tag this ticket: login page is slow"}],
    service_tier="standard_only",
)
print(message.usage.service_tier)
```

The printed `usage.service_tier` field reports which tier the Claude API assigned. Standard tier requests get best-effort availability alongside all other requests.